**Worked example: fixing a project-scoped Claude for Legal install**

An employment lawyer installs `employment-legal`, the plugin that Anthropic's Claude for Legal (repository anthropics/claude-for-legal) assigns to employment lawyers and HR counsel. Asked in Claude Code whether to install for this project only or for all projects, she chooses project scope because it feels safer.

She restarts and runs the setup interview, through which the plugin learns her playbook. The result goes into her practice profile, the file every skill reads, at `~/.claude/plugins/config/claude-for-legal/<plugin>/CLAUDE.md`. She can later edit it, re-run setup, or tell a skill to update it.

Next she runs her first command, `/employment-legal:wage-hour-qa`, and points the plugin at a file in Documents. It answers with an "I can't read [file]" message. The repository's QUICKSTART.md says this most often means a project-scoped plugin and a file outside the project folder, which matches her case.

She could move the file into the project folder. She reinstalls at user scope instead, running the second command from her home directory:

```
/plugin uninstall employment-legal
/plugin install employment-legal@claude-for-legal
```

This is the scope QUICKSTART.md recommends, because most skills need to read the user's files and project scope blocks anything outside the project folder. According to the guide, she gives the plugin no additional file access by switching. It can still read only files she explicitly points it at or files in the current directory, and it now works from any folder.

The same advice applies to her colleagues. Product counsel would install `product-legal` and begin with `/product-legal:is-this-a-problem`, and an IP lawyer or patent agent would install `ip-legal` and begin with `/ip-legal:clearance`.